After a client passes an internal review, the admin panel of a market-intelligence chatbot instantly shows "approved" and promises that safety data will go to the vendor's bucket. Analysts can ask Claude anything in this product.

The label comes too early. For Enterprise Frontier Safeguards (EFS), in beta for customer traffic on select models, approval is divided between two parties. The vendor checks the customer's eligibility on its own systems and marks the customer's user profile, the API record that identifies that customer's requests, as eligible. Anthropic then approves or declines it. The panel should show approval only after Anthropic's decision.

This flow has limits. It applies only where customers must be eligible, as they must here because the offering accepts open-ended prompts and returns open-ended output. It also doesn't apply if Anthropic told the vendor that its customers apply directly, in which case the vendor neither checks nor marks them.